Plugin access at a solar installer is kept in a YAML file, and a Go service applies it nightly. Its author has sketched separate branches for "create", "change" and "already correct".

One Plugins API request handles all three cases. `POST /v1/organizations/plugins/{plugin_id}/installation_settings/{target}` creates the setting for an organization-owned plugin or changes the value it holds, and returns the setting. Sending the value the target already holds changes nothing. The endpoint is for Claude Enterprise organizations only and needs an Enterprise Admin API key with `write:plugins`. `{target}` is `organization` or a group's `rbac_group_` ID.

The body has one field, and it is required:

```json
{ "installation_preference": "auto_install" }
```

Allowed values are `required`, `auto_install`, `available` and `not_available`. Go and C# name the field `InstallationPreference`; Java and PHP use `installationPreference`. Writing the `organization` target also ends the plugin's inheritance of its marketplace's default.